An independent developer has an idea for improving how the Model Context Protocol (MCP) community works. Since it concerns process and not protocol behavior, she expects that any friendly contributor could back it and that a decision could come at any time of year.

SEP-3398, the MCP process proposal accepted on 2026-10-14, says otherwise on both points. Each SEP (an MCP proposal) is sponsored by a Working Group or by the Core Maintainer group. All SEP types, hers included, use the scheduled Core Maintainer review window, which opens 6 months before a release and closes at the soft freeze, 2.5 months before it. Drafting does not have to wait, because proposal development continues year-round. She can write and refine her proposal now, seek sponsorship from one of those groups, and aim to be ready for the window.